Before a design review, a program manager asks the engineer to strip out the six enclosure versions that never built, so the list looks cleaner. The design-space-explore skill in Anthropic's Claude for Manufacturing plugin is written against exactly that. The skill generates variants of an Autodesk Fusion model and lists them in a variant manifest, one row per variant with its status, and a failed or skipped variant stays in that manifest and is never dropped. The skill's reasoning is that a dropped row is indistinguishable from a variant nobody considered. If the six rows vanished, the trade study built from the manifest by `trade-study-report` would report a design space, the range of possible designs, narrower than the one actually explored. Keeping them shows reviewers that those six configurations were part of the batch.